**I've been freezing every single request field for the whole conversation to keep Claude's thinking valid. Is that overkill?**

For the prefix check, yes. On Claude models with preserved thinking, such as Claude Opus 5.6 and Claude Haiku 5.5, this check verifies that what came before a returned thinking block hasn't changed, and it compares three things only: `system`, `tools`, and messages.

Other Claude API parameters fall outside the comparison. `model`, `effort`, `max_tokens`, `tool_choice`, `metadata` and `thinking.display` can all differ from one turn to the next without counting as a change. Put your care into the compared parts instead: build `system` and `tools` once per conversation, return assistant turns exactly as received, and add updates as new messages at the end. Even one altered word in a tool description counts.